Seven headed parts organize the findings gathered about a device or drug. An intervention overview comes first, giving the type, indication, description and mechanism of action. After it come similar clinical trials, the FDA regulatory pathway, FDA guidance documents and study design recommendations. Key insights and recommendations follow, and next steps close the list. This layout is the research summary template that Claude fills in during Research Only mode of the clinical-trial-protocol skill, part of the anthropics/healthcare repository from Anthropic on GitHub.